**Q: I run operations at a small firm and just heard about Claude's finance agent templates. What kinds of jobs do they actually handle? Do they have names I could look for?**

Anthropic's ten financial services agent templates, announced on May 5, 2026, cover work such as building pitchbooks, screening KYC files and closing the books at month-end. Three of the agents in Claude's plugin list match those jobs: Pitch builder for pitchbooks, KYC screener for KYC files, and Month-end closer for the month-end close. Those three are only part of the set, which has ten templates in total. Each template is a ready-to-run agent that a firm can start from, and Anthropic describes the jobs as some of the most time-consuming in financial services.